# Worked example: AWS Secrets Manager behind a self-hosted Agent Proxy

A team runs Claude Code's self-hosted Agent Proxy in Kubernetes on AWS. Two credentials on claude.ai are secret references (`secret:<id>`), each naming an entry in the proxy's secrets file, and both values live in AWS Secrets Manager.

```yaml
signing-cred:
  material: aws-secretsmanager:example-signing-cred
  allowed_hosts: [data.example.com]
partner-token:
  material: aws-secretsmanager:example-partner#header
  allowed_hosts: [api.example.com]
```

Both entries use names rather than ARNs, so the secrets must be in the region that `AWS_REGION` sets. `example-partner` is a JSON object, and `#header` sends just its `header` string field.

`signing-cred` backs an AWS SigV4 credential, whose value is the whole credential in one JSON line:

```json
{"access_key_id":"<id>","secret_access_key":"<secret>"}
```

If the credential had a session token, the team would add `session_token` to this line, since a SigV4 credential holding a reference saves none.

For access, the proxy's pod receives its own IAM role through EKS Pod Identity; IRSA is the other option. The role has `secretsmanager:GetSecretValue` on these two secrets alone and `kms:Decrypt` on the team's customer managed key. On a VM, the instance profile would be the identity unless another source supplied one, and because any process on the VM could use it, it would get no further grants for this material.

The network allows outbound 443 to the region's Secrets Manager endpoint; a VPC endpoint for it would also work.

Later the team considers an `identity: aws_credentials` entry. With one, sessions' calls run as the identity that reads these secrets, so the AWS limits apply, and Secrets Manager and other risky hosts stay out of that entry.